`skills/rtms/references/media-types.md` is a reference file in the RTMS skill of the partner-built Zoom plugin for Claude, kept in the GitHub repository anthropics/knowledge-work-plugins under `partner-built/zoom-plugin`. Titled "RTMS - Media Types", it documents the data formats of five kinds of Zoom RTMS stream: audio, video, transcript, chat and screen share. For these streams it lists option values, example configuration objects and JavaScript handlers built on `RTMSManager`.